**0.20.0 and `auth.server/authorizer@v1`: what changes?**

*Custom authorization service replacing the built-in roles, self-hosted Claude Managed Agents going to 0.20.0. Config says `auth.server/authorizer@v1`. Leave it? Or bump it everywhere now?*

Neither. Change `auth.server/authorizer@v1` to `auth.server/authorizer@v2` in the new release's settings only, which on Kubernetes means `server.config`. Release 0.20.0 won't start with `@v1`, and the old release accepts nothing but `@v1`, so the old release's files must keep their current value.

Check your service's side too. If the authorization service or a proxy in front of it inspects the `X-Cma-Extension-Interface` header, configure it to accept both versions. Make that update before you upgrade the servers.